**Seeking an MCP role without waiting to be nominated**

A contributor to the Model Context Protocol (MCP) project who feels ready for a role does not have to wait for a sponsor to nominate them. They can put their own name forward, provided they also gather whichever sponsors the role requires. For Member status, that means 2 Members or Maintainers from different organizations, or 1 Core or Lead Maintainer. The project's advancement process accepts this route, self-nomination, alongside nomination by a sponsor.